An elementary literacy coach wants a fourth-grade lesson plan to quote the official standard word for word, because paraphrases keep creeping into her teachers' plans. When the Learning Commons Knowledge Graph is connected, Anthropic's `k12-lesson-plan-creation` skill tells Claude to look up the standard with `find_standard_statement` and the subject set to English Language Arts. Codes in this subject look like RL.4.3, RI.6.6, RF.1.2b, W.8.1 and L.5.4. A search by code takes this shape:

```
find_standard_statement(code="RL.4.3", academicSubject="English Language Arts")
```

If the code search returns nothing, the skill falls back to a keyword search, with at most 3 search attempts in total. Claude is told to place the statement text in Section 1 of the lesson plan verbatim, exactly as written.